**Q: IDC's Claude Code results come from just four organizations. How can I check whether the assumptions hold for my own teams?**

Anthropic suggested doing that check in its December 3, 2026 article on the IDC Business Value Solution Brief for Claude Code, a study it sponsored. It offered the study as a reference point and named tools for testing the assumptions against your own numbers. The first is the Claude Code analytics dashboard and its Value tab. The second is contribution metrics, which were in beta when the article was published. The third is smart reports, which are limited to eligible Claude Enterprise customers.